**Q: Do I need extra permissions to see reviewer comments and metrics for our Claude directory listing, on top of being able to submit?**

No extra permission is needed. The submissions dashboard at claude.ai/directory/manage uses the same access as submitting a connector to the Claude directory, so the plan and role requirements for submitting are the ones that apply to the dashboard too. If you meet them, that single level of access lets you view your organization's submissions, read the server metrics, see reviewer feedback, edit listings and submit them. Someone who qualifies to submit can already do all of the viewing and editing work in the dashboard.